A developer has just scored her unmodified Claude-powered tutoring bot for the first time. The randomly chosen cases she plans to study average far lower than the ones she is holding back, and she wonders whether to start editing the prompt anyway.

The `/claude-api hillclimb` workflow in Claude's `claude-api` skill includes a check at exactly this point. The baseline is the run of the unmodified app across the full eval set. After it, the mean score on train (cases whose transcripts are read to propose changes) and on test (cases scored but never read) should agree within noise. If they don't, she re-draws the split before round 1, again at random and stratified by `tags[0]`. The timing matters because the split is fixed once for the loop and is not changed afterward.